A scheduler at a furniture plant will receive data as files dropped into a folder each night. She asks how anyone would notice if the files stopped coming, and she does not know who in the building runs the report.

A scheduled export is Tier 7, the last rung of the access ladder in the custom-connector skill of the Claude for Manufacturing plugin. Every export specification ends with three items. The first is how it fails: silently, because the folder stops getting newer. The second is how that failure is detected: the freshness check in the `data-consolidate` skill, which is mandatory for that reason. The third is who owns the export, given as a role such as "your ERP administrator" or "the IT person who schedules the report", even when no name is known.

Asking the scheduler to designate someone does not count as naming the owner.